**Q: My app sends Claude a huge prompt, and users stare at a blank screen before the first word shows up. Is there a trick for using the time they spend typing?**

Yes. The Claude Cookbook describes one called speculative prompt caching (published May 15, 2025). It targets time-to-first-token (TTFT), the delay between sending a request and receiving the first piece of output. Your application warms up the prompt cache while the user is still working out what to ask: it sends the large context to the Claude API early, with caching turned on, so the loading work overlaps with the typing. Once the question arrives, the API answers from a cache that is already warm. The Cookbook demonstrates the pattern in Python with `AsyncAnthropic` and the model `claude-sonnet-5-5`.